# Test plan: a conversation store for Claude models with preserved thinking

**Purpose.** On Claude models with preserved thinking, a difference in `system`, `tools`, or an earlier message can invalidate the thinking that follows. The request then fails the prefix check and can receive a 400 error. These tests confirm that our store only ever adds to the end of a conversation.

**Platforms.** The feature is stable on the Claude API, Amazon Bedrock, Amazon Bedrock (bedrock-runtime), Claude Platform on AWS, Claude Models on Google Cloud (Anthropic managed and Google managed), and Microsoft Foundry. Run the suite for each one we deploy to.

**Tests.**

1. *History is stable.* Build two consecutive requests. The earlier messages in the second must match what the first sent, with new content only after them.
2. *The opening is built once.* Advance the clock by a day between requests. `system` and the first message must not change.
3. *Injected context persists.* Have middleware add a text block to a user message, save the conversation, and reload it. The block must come back with its message. If it doesn't, the next request places different content before the same thinking.
4. *Updates aren't repeated or removed.* Change a context value once. It must be stated once and still be present on later requests.
5. *Empty thinking survives.* Round-trip a response containing a thinking block with empty text. The block must remain, because its `signature` holds the encrypted reasoning.
6. *Order survives.* Pass a response through each serializer, filter, and stream parser. The full `content` array must come out whole and in the same order.

**Out of scope.** Turns that hold a `fallback` block have their own rule, so tests 5 and 6 exclude them.